`openshell/`, a Claude Managed Agents self-hosted sandbox demo in Anthropic's claude-quickstarts repository, runs each session in its own NVIDIA OpenShell sandbox governed by `policy.yaml`. That file holds a filesystem allowlist and one network rule, covering six routes on `api.anthropic.com`. The host runs the `ant` CLI poller and the sandbox runs the CLI too, with no SDK worker. `ant beta:worker run` reads the per-session token from stdin through `--work-secret-file`, so the environment key, the credential the host polls with, never enters a sandbox.